PDF requirements for a Claude request cover format, size, and page count:

| Requirement | Limit |
| --- | --- |
| Format | Standard PDF without a password or encryption |
| Request size | 128 MB on the first-party Claude API; other platforms vary |
| Pages per request | 600, or 100 when the request's context window is under 1M tokens |

The size and page limits are measured against the entire request payload. Anything else sent together with the PDFs counts toward them as well.